Finalizing a policy and deleting a site are both examples of final or permanent actions, and a user managing privacy documents through Claude is meant to be asked before such a step happens. The claim reads: "Claude asks before anything final or permanent, like finalizing a policy or deleting a site." It appears, without reference to a specific model version, in the Claude marketplace listing for the iubenda plugin, which generates policies and cookie banners.